Ingesting millions of rows per second and coping with the most heavily concurrent workloads, while query speed is not compromised, is what one Claude Marketplace listing promises under the name "Real-Time Analytics". The listing belongs to ClickHouse Cloud, a fully managed analytical database, and these performance statements are claims that the listing makes for the product.